`smb-router` has a routing table where new skills in Anthropic's Small Business plugin are registered. According to the plugin's skill authoring reference, the entry holds the trigger phrases the owner actually uses and any connector the skill requires. The connector field matters because the router refuses to route to a skill whose required connector isn't connected. After registration, a schedule is offered if the task recurs, which turns "a skill I could run" into "something that happens without me."